**How should I decide which teams get which connectors in our Claude Enterprise rollout, and whether Claude can edit things?**

Make two decisions for every connector, which is a link that gives Claude access to another application such as a drive, wiki or ticket tracker. The first is which groups get it. The second is the depth: read-only or read-write, chosen per tool where the connector offers that control. Treat both as a judgment call about risk.

One question sorts most cases. For each connector, ask which group's work needs write access every week. A group that files tickets all day is a plausible candidate for read-write on the tracker. A group that mainly looks things up in that system can stay read-only.